**What a skill evaluation looks like in chat**

A high school chemistry teacher asked Claude, in an ordinary chat, to test her lab handout instructions. She expected a comparison with pass rates. Claude went through her prompts one after another and showed each result.

That is the expected behavior of `skill-creator`, the Anthropic skill that helps write and test custom skills (folders with a `SKILL.md` file of instructions that Claude loads when a task matches). In chat, `skill-creator` works through the test prompts one at a time and shows the results in the conversation, where she can read each handout and decide what to revise.

The skill does more in Cowork and Claude Code than in chat. There it also runs the same prompts without her skill as a baseline, runs everything in parallel, and adds pass rates, timing, and token counts.